**Service accounts are stuck in my Terraform state and every plan errors on them. I'm signed in with a plain `ant auth login`. Should I drop them from state?**

Leave the state alone. With the beta Anthropic provider on the Claude API, a login or federation profile that lacks the `org:admin` scope can't see service account or federation resources. Any plan, apply or destroy that reaches them halts with an error and retains them in state. That error is no evidence of deletion, so `terraform state rm` is the wrong response.

Give the provider block that manages those resources a credential with `org:admin`, then plan again. Should any of them truly be gone, the new plan will propose creating them.